**The Alice and Bob phishing attack on MCP URL mode elicitation**

This attack targets URL mode elicitation in the Model Context Protocol (MCP, version 2026-07-28), where a server sends a user to an external URL. It is possible, without proper mitigation, when the MCP server acts as an OAuth client of a third-party service. A malicious user, Alice, triggers an elicitation on a benign server, which generates an authorization URL. Alice's client displays the URL and asks for consent. She does not click it. She tricks Bob, another user of the same server, into opening it, and Bob completes the authorization believing that he is authorizing his own connection.